Sales staff at a medical supplies distributor often open PowerPoint on shaky hotel Wi-Fi. Their Claude Enterprise administrator, Ines, wants to know when the Claude add-in learns where to send its traces, and how it copes with a failed request.

Claude for M365 (the Claude add-ins for Excel, PowerPoint, Word, and Outlook) fetches custom OpenTelemetry collector settings from the Claude admin console at two moments: when the add-in loads and when a user signs in. It waits up to 15 seconds for the answer. After a failed read, it tries up to three more times over the next two minutes. Traces sent before an answer arrives do not go to the organization's collector.

Only a collector set in the Claude admin console is read this way. The schedule does not describe settings delivered through other channels, such as a manifest URL or bootstrap endpoint in a direct-provider deployment.